**Q: Smart Reports can apparently name individual employees. Can we see when somebody looked at a report that way?**

Yes. A Smart Report is an aggregate analysis of the organization's usage over a date range, and its default rendering identifies no member. The Compliance API's `GET /v1/compliance/activities` feed records `claude_insights_report_attribution_viewed` in three situations. The first is when a report is viewed or downloaded with its usage findings attributed to individual, identified members of the organization. The second is when one of the sessions that the report lists is inspected from that attributed rendering. The third is when an organization admin is shown which members one of the report's recommendations suggests. Pass the type name in `activity_types[]` to list these records.